**Worked example: a message thread that expires between turns**

Message threads (beta) let the Claude Messages API retain a conversation briefly. This trace follows a recipe assistant on `claude-opus-5-6`. Every request carries the beta header `message-threads-2026-08-12`.

**Turn 1: create.** The body holds everything so far, including `system`. Any `tools` would go here too.

```json
{
  "model": "claude-opus-5-6",
  "max_tokens": 1024,
  "system": "You are a cooking assistant.",
  "messages": [{"role": "user", "content": "Suggest a soup."}],
  "thread": {"type": "create"}
}
```

The API files this exchange, Claude's answer included, under the response `id`.

**Turn 2: continue.** Only the new message travels. `system` is absent, as `tools` would be, since the thread preserves the create request's values.

```json
{
  "model": "claude-opus-5-6",
  "max_tokens": 1024,
  "messages": [{"role": "user", "content": "Make it vegetarian."}],
  "thread": {"type": "continue", "previous_message_id": "<turn 1 id>"}
}
```

**Turn 3: a failed continue.** The user returns after a long break and asks about side dishes. The application has kept no timer and needs none. It sends a continue request that names the turn 2 `id`, because each turn builds on the newest response. The API answers 404 with `thread_not_found`.

**Turn 3 again: replay.** The application sends a fresh create request. It includes `system` and five messages: both earlier user messages, both of Claude's replies, and the side-dish question.

**Turn 4: continue.** `previous_message_id` now holds the `id` returned by the replay, and requests go back to carrying new messages only.